**New to browser automation here! When a browser action in Claude's beta Messages API points at a spot with x and y numbers, what are those numbers measured from?**

They are viewport pixels. In the `browser` toolset, a point is described by a `BetaBrowserCoordinateTarget`, an object with `type: "coordinate"` and two numbers. The `x` value counts pixels from the left edge of the viewport, and `y` counts pixels from the top edge. Each has a minimum of 0. The frame is the same as that of a full-viewport screenshot, so a position read off such a screenshot is expressed in the same coordinates. This target points 120 pixels from the left and 80 from the top:

```json
{ "type": "coordinate", "x": 120, "y": 80 }
```